**The per-session directory under `/host/outputs`**

`/host/outputs/$ANTHROPIC_SESSION_ID` is the host directory that the example Claude Managed Agents (beta) spawn script creates for each session and mounts at `/workspace` in the sandbox. You choose the `/host/outputs` part.

```bash
mkdir -p "/host/outputs/$ANTHROPIC_SESSION_ID"
```

The `docker run` flag `-v "/host/outputs/$ANTHROPIC_SESSION_ID":/workspace` does the mounting. After the sandbox exits, you collect the session's deliverables there. Expect the downloaded `skills/` tree and any intermediate files beside them.